Aiko, a backend developer at a translation service, knows that Anthropic's API value for permitting every geography is a single word. The Terraform field she is filling in expects a list, and she is unsure how to write it.

The field is `allowed_inference_geos`, nested under `data_residency` in the `anthropic_workspace` resource of the Anthropic Terraform provider. It is a List of String holding the inference geo values that the Workspace permits. In Terraform, the API value "unrestricted" is written as the one-element list `["unrestricted"]`:

```terraform
data_residency = {
  allowed_inference_geos = ["unrestricted"]
}
```

That value allows all geos, and it is also the default if the field is omitted. Aiko can instead list specific geos to permit only those. If she later removes the field from her configuration, the workspace keeps its current value.